**A tutorial I found sets a fixed number of tokens for Claude to think with. Should a new project copy that?**

Don't copy it for new work. That tutorial describes extended thinking, the mode with a fixed token budget. It is deprecated and belongs to earlier Claude models.

With a model such as Claude Opus 5.6 (`claude-opus-5-6`), use adaptive thinking in the Messages API, where the amount of reasoning adapts to the request: little or none for a one-fact question, a lot for a tricky bug. In the Python SDK, pass this to `client.messages.create`:

```python
thinking={"type": "adaptive"}
```

To influence how much Claude thinks, adjust effort up for deeper reasoning or down for lower cost.